**Annotated trace: four events from one Claude Managed Agents session**

A developer logged what her client saw during a single session and marked which fields were present.

| Event | Sent or received | `processed_at` when first seen |
| --- | --- | --- |
| `user.message` | sent while earlier events were pending | `null` |
| `user.custom_tool_result` | sent | timestamp |
| `event_delta` | received on the stream | field absent |
| `agent.message` | received | timestamp |

*Row 1.* `processed_at` is an ISO 8601 timestamp set when an event finishes processing. On an event you send, `null` means it is still queued behind earlier events.

*Row 2.* Three sent types skip that wait: `user.define_outcome`, `user.custom_tool_result` and `user.tool_result`. They are processed on receipt and echoed back with `processed_at` already filled in.

*Row 3.* `event_delta` and its companion `event_start` are stream-only previews. They carry just the `id` of the event being previewed, so a parser that demands a timestamp on every stream item will fail on them.

*Row 4.* This is an ordinary persisted event. All persisted events have `id`, `type` and `processed_at`.

She then checked her log against the Console session viewer. The Events tab of its Inspector side panel lists raw events in server order with the JSON for each one. Its Deltas view shows messages that streamed while the page was open, so streaming from before she opened it was not covered. To reach the `agent.message`, she typed its ID into the transcript's Filter events box, which also matches type, tool name or text, and where Enter steps between matches. Adding `?event={event_id}` to the session URL produced a link she could send to a colleague.